"It's only a minor bug, and in a feature we label experimental," says Greta, a product owner for a chat server, who would like to drop the matter. Her security engineer is using the Default Attack Surface Reduction stage of the attack-surface-analysis skill in the Claude Security plugin for Claude Code, which takes a different position. The skill says the severity of individual bugs found in candidate code, meaning code reachable by default that no default functionality uses, is not the point. In its view, even a low-severity bug in experimental code underscores that such code should not be reachable without explicit enablement. The skill reasons that a vulnerability report removes one bug, while a reachability gate puts every bug in the gated code, including those not yet found, out of an attacker's reach.